**`Did you mean one of` in tool type errors**

`Did you mean one of` introduces the list of accepted tool types in a Claude API 400 `invalid_request_error`. It appears in the `does not support tool types` message, which is returned for any Anthropic-defined tool type that the model doesn't support, computer use being just one case. For Claude Opus 5.5 given `computer_20251124`, the message starts like this:

```text
'claude-opus-5-5' does not support tool types: computer_20251124.
```